A travel-itinerary builder counts its agent runs by making one list call and measuring the array that comes back. The total looks far too low.

Claude API list endpoints return results in pages, and each response holds a single page in its `data` array. Many list endpoints, including `GET /v1/sessions` in the beta Sessions API for Claude Managed Agents, use these names:

- `limit`: a query parameter for the maximum number of items per page
- `page`: a query parameter that takes an opaque cursor from a previous response
- `next_page`: a response field with the next page's cursor, or `null` when no results remain

```
GET /v1/sessions?limit=10
GET /v1/sessions?limit=10&page=<next_page value>
```

The developer repeats the call, passing each `next_page` value unchanged as `page`, until `next_page` is `null`. Some endpoints, such as the Message Batches API and the Models API, use `after_id` and `before_id` instead.